An extra `image` block on the last `tool_result` of a batch is how an application using the computer use toolset (`computer_toolset_20260801`) supplies a screenshot that Claude didn't request. A batch action is several member calls in one response, and the technique applies when the batch doesn't end with `screenshot`. Claude then always receives the current screen, one round trip sooner than if it had to ask. This result answers a final `type` call:

```json
{
  "type": "tool_result",
  "tool_use_id": "toolu_01Ppr3sZ3TnE9m6VUu4RyH2K",
  "toolset_name": "computer",
  "content": [
    { "type": "text", "text": "OK" },
    {
      "type": "image",
      "source": {
        "type": "base64",
        "media_type": "image/png",
        "data": "iVBORw0KGgo..."
      }
    }
  ]
}
```